Kofi, a product manager at a platform built on Claude, sees that a business customer now shows as approved for Enterprise Frontier Safeguards. He is about to tell the customer that customer-owned storage is approved as well, and an engineer stops him.

The value he saw is the `status` field, of type `UserProfileProgramStatus`, in the `UserProfileEfsProgram` object of the User Profiles API. It records Anthropic's decision on the entity that a user profile represents. It is `pending` while the decision is awaited, `active` once Anthropic has approved the entity for the program, and `rejected` once Anthropic has declined or has removed the entity from the program.

`active` does not mean that any one feature is approved. To answer the storage question, Kofi's team must read the feature it needs in the `features` map, where customer-owned storage is keyed `storage`.